**Q: I saw something called Survey Builder in the Claude marketplace. Who makes it, and what is it actually for?**

Survey Builder is a Claude plugin made by Jotform Inc., and it appears as a listing in the Claude marketplace. Its job is working with Jotform surveys from Claude. With it, a user can create new surveys, edit ones that already exist and share them. The plugin also covers what happens after a survey is built: it manages the collection of responses and lets the user explore permitted replies. The developer is Jotform Inc., and the surveys it handles are Jotform surveys, so it suits people who build or run their surveys on Jotform.